Four teams, approximately 15 engineers and a three-month timeline defined the pilot in which a European telemedicine company tested Claude Code. That company was Medgate, and its partner was the consulting firm OWT. Described in Anthropic's case study as Switzerland's leading technology consultancy, OWT is a Swisscom company whose more than 200 experts are located across Switzerland.